**Provisioning a key for a colleague who reviews Slack settings**

A teammate is asked to report how Claude is set up across Slack and requests credentials. First confirm that the organization is on Claude Enterprise, since no other organizations can use this beta. The reviewer then needs an Enterprise Admin API key, and one scope covers the whole audit: `read:claude_tag`. The interface they will call is the Claude Tag API, whose beta header is `experimental-claude-tag-2026-10-21`.